**Next sprint I'm wiring our Node.js service to Claude via Microsoft Foundry. Going by the Google and Amazon ones, I'd guess the npm package has "microsoft" in its name?**

The package is named after Foundry, the product, rather than the company. Install it like this:

```bash
npm install @anthropic-ai/foundry-sdk
```

It provides the `AnthropicFoundry` client, which is what a TypeScript project uses to reach Claude through Microsoft Foundry. Foundry is one of the platforms that the Anthropic TypeScript SDK supports through a dedicated package. Others include Amazon Bedrock (`@anthropic-ai/bedrock-sdk`) and Google managed Claude Models on Google Cloud (`@anthropic-ai/vertex-sdk`).